**Q: So I put Claude Code in Plan Mode, typed out my feature idea, and instead of getting to work it started asking me questions! Did I write a bad prompt? What am I supposed to end up with?**

Questions are a normal part of Plan Mode, the Claude Code mode you turn on with Shift + Tab. While Claude reads files and runs shell commands to analyze your codebase, it asks clarifying questions along the way, and it does this without editing your source files. What you end up with is a detailed plan that Claude can execute. Review that plan, and if it looks good, accept it so that Claude works through it.